**What to check when paying for Claude does not go through**

Someone troubleshooting a refused payment to Anthropic for Claude can work through six questions. Is the billing location one that Anthropic supports? Does the billing address match the bank's records? Was any required 3D Secure authentication, such as a one-time password, finished? Is the payment method an accepted type? Does the balance cover the full purchase? Could a temporary technical problem or network disruption have interfered? Each question corresponds to a factor that commonly contributes to a card decline.